**Worked example: a ticket handled by Brainlabs' "Get Stuff Done" agent**

The media agency Brainlabs was described in Anthropic's case study as one of the early customers running Managed Agents inside Notion. In this setup Claude is triggered when work changes state. CTO Ben Vincent explained the mechanism: "We use actions. We get them to look at the Notion boards, and when something is happening it fires off to Claude."

One such agent is a task agent called Get Stuff Done. Suppose a ticket asks for a research document.

1. The ticket sits on a Kanban-style board in Notion.
2. A Notion agent assesses it. If it judges the work complex enough, it tags the task with "Claude."
3. The managed agent picks up the tagged task.
4. It draws on the company's skills library and on connectors to Slack, Google Calendar and other platforms.
5. It produces the research document. PowerPoints are another kind of output.

The library in step 4 holds skills, the custom automations that Brainlabs employees wrote for Claude Cowork, and it also lives in Notion. Brainlabs put it beside its knowledge base, meeting notes and workflows so that non-developers could use it. Notion packages each skill and pushes it to GitHub for revision, while the Notion page stays the source of truth. Two controls govern those skills: a designated owner reviews and approves changes before they go live, and a skill pulls only the data that the person running it is already authorized to access.

Brainlabs used Get Stuff Done on its own projects, including managing the Cowork rollout. For more complex server-side agents that would sit alongside the Notion-hosted ones, the team was evaluating the Claude Agent SDK.